An Anthropic credential profile created by `ant auth login` (the Claude Platform CLI) or by the keyless Console sign-in can have its expired credential swapped for a fresh one from inside Claude Code. This takes a machine where the keyless sign-in is offered, and organizations that disabled sign-ins without an API key must move to an API key. Otherwise, run `/login`, select the Anthropic Console account, and then select **Sign in with your Console account**.